**Q: I'd love to see how my Claude research agent's thinking evolves over a long job, not just the final write-up. Any prompt that makes it keep notes?**

Anthropic's sample prompt for complex research asks for exactly that:

```text
Search for this information in a structured way. As you gather data, develop several
competing hypotheses. Track your confidence levels in your progress notes to improve
calibration. Regularly self-critique your approach and plan. Update a hypothesis tree or
research notes file to persist information and provide transparency. Break down this
complex research task systematically.
```

The hypothesis tree or research notes file is the record you can inspect, since its stated purpose is to persist information and provide transparency. The progress notes carry Claude's confidence levels, which are tracked to improve calibration. The prompt is intended for complex research tasks with Claude's latest models, where it helps Claude work through large corpora methodically and critique its findings iteratively.